A writer of interactive fiction uses an agent to playtest her branching stories. She copies every conversation into a text file right after it ends, because she assumes the record vanishes once the run is over.

In Claude Managed Agents (beta), it doesn't. Sessions are stateful resources, and a session's transcript persists until you delete it. Her playtests stay stored unless she removes them, which also means that clearing out old ones is her job.

The retention status matches this. Managed Agents is not eligible for zero data retention (ZDR), and the only exception is self-hosted Managed Agents under Legacy ZDR. Running a self-hosted sandbox outside Legacy ZDR does not qualify for that exception.